**Q: I'm running just one Rivet module. My understanding is that setting a port variable is optional in that case. Have I got that right?**

Yes. In the Rivet SDK reference of the partner-built Zoom plugin for Claude, `RIVET_PORT` is marked optional. It sets the HTTP receiver port for a single-module setup. The reference says the default is "often 8080", which stops short of promising 8080 in every case, so set the key yourself if you need a specific port:

```env
RIVET_PORT=8080
```

Multi-module setups work differently, with a separate key for each module, such as `RIVET_CHATBOT_PORT` for the Chatbot module.